Unbounded frame handling can cost performance, unprotected raw buffers can expose sensitive data, and native addon dependencies can suffer version mismatches. The first two risks are conditional: the overhead applies when frame handling has no bound, and the exposure applies when the buffers are left unprotected. All three are listed under Risks on the Raw Data Pattern page for the Zoom Meeting SDK on Electron, in the partner-built Zoom plugin for Claude from the anthropics/knowledge-work-plugins GitHub repository.